# Decision guide: choosing what an MCP client listens for

This guide is for clients built on Model Context Protocol (MCP) specification version 2026-07-28 that need to hear about changes on a server.

**Which request should the client use?** Use `subscriptions/listen`. Code written around the former `resources/subscribe` RPC or the HTTP GET endpoint moves to it, since it replaces both. It differs from a one-off request in that it opens a server-to-client stream, which remains open and goes on delivering notifications until the client cancels.

**Which filter field matches the need?** The request's `notifications` filter selects the event types.

- To learn that the server's tools changed, set the boolean `toolsListChanged` and receive `notifications/tools/list_changed`.
- To learn that its prompts changed, set the boolean `promptsListChanged` and receive `notifications/prompts/list_changed`.
- To learn that the list of resources changed, set the boolean `resourcesListChanged` and receive `notifications/resources/list_changed`.
- To follow particular resources, put their URIs in `resourceSubscriptions`, a `string[]`, and receive `notifications/resources/updated` for them.

The last two are easy to confuse. One concerns the resource list, and the other concerns updates to named URIs. A client that wants both includes both:

```json
{"resourcesListChanged": true, "resourceSubscriptions": ["file:///project/config.json"]}
```

Every field is optional, and a field that is omitted means no subscription to that type.

**One subscription or several?** A single filter can combine fields, as shown above. A client MAY also run multiple subscriptions concurrently, such as one for tools-list changes and a second for resource updates. It tells them apart by the `io.modelcontextprotocol/subscriptionId` value in each notification's `_meta`, which is the JSON-RPC request ID of the `subscriptions/listen` call that opened that stream.